# Memo to a new engineer: where uploaded and fetched content goes in Claude API requests

Welcome to the research assistant project. Our client tools, which our own code runs when Claude emits a `tool_use` block, read webpages, open user uploads and query third-party APIs. Here is how their output should reach Claude.

None of that material is written by us, and the same holds for inbound email if we add it. Someone who can influence a page or a file might plant instructions in it that try to steer Claude elsewhere, an attack called indirect prompt injection. Treat it all as untrusted. It belongs inside `tool_result` blocks, never in the `system` prompt or in a plain user `text` block.

You will rarely need a workaround, because `tool_result` content is flexible. It can be a string, or a list of `text`, `image`, `document` or `search_result` blocks. An uploaded note can go back like this:

```json
{
  "role": "user",
  "content": [
    {
      "type": "tool_result",
      "tool_use_id": "toolu_01",
      "content": [
        {
          "type": "document",
          "source": { "type": "text", "media_type": "text/plain", "data": "Q3 field notes" }
        }
      ]
    },
    { "type": "text", "text": "What should I do next?" }
  ]
}
```

A photo would use an `image` block with a base64 source such as `image/jpeg`. Computer use and browser use member tools have a shorter list: `text` and `image`, plus one `browser_state` block for browser use.

Notice that our own sentence sits after the result. Putting text ahead of a `tool_result` produces a 400 error. Trailing text is fine here because the turn called only client tools. If Claude had also called a server tool (one it runs internally) whose result block was still missing, the message would have to contain `tool_result` blocks only.